**We have three Anthropic organizations: staging, internal, and the one our product uses. Which one should our AWS account be linked to?**

Link it only to the organization that creates your user profiles, the records that separate each end customer's traffic. The link lets Anthropic tie the user profile IDs on your Amazon Bedrock requests to those profiles, and the same rule applies to a Google Cloud project used with Claude Models on Google Cloud (Google managed). Pick carefully, because you can't unlink an account or project yourself. Also check whether it already has access of its own from Anthropic. If it does, ask your Anthropic account team before you link it, since linking can end that access, a data retention exemption being one example.